**Learning one schema for two blocks**

A reader who knows the attributes of one block on an effective spend limit row already knows those of the other, because the Anthropic Terraform provider defines them identically. Variant by variant, the read-only attributes match, and where a variant such as `organization` has none, it has none in both places. The paths below differ only in their second segment. These mirrored blocks are `items.scope` and `items.source` of the `anthropic_beta_effective_spend_limits` data source.

```text
items.scope.user.user_id
items.source.user.user_id

items.scope.rbac_group.rbac_group_id
items.source.rbac_group.rbac_group_id
```